Dmitri inherited a deployment tool at an insurance broker. It looks up an old integration's membership in a workspace, and the lookup now returns 404 even though he copied the IDs correctly.

A 404 is what the Claude API gives when the service account has been archived. This applies to Get Service Account Workspace Member in the beta organization API:

```
GET /v1/organizations/workspaces/{workspace_id}/service_accounts/{service_account_id}
```

So Dmitri should find out whether someone archived the account named by `service_account_id`. If so, the endpoint will not return its membership record, and the tool should expect the 404 or stop querying that account. The status differs when the workspace is the archived item: that case returns 400. The call requires an OAuth access token with the `org:admin` scope; Admin API keys are not accepted.